**What can I do with external keys through the Claude API? Is there a set of endpoints for them?**

There is. The Claude API's External Keys endpoints sit under `/v1/organizations/external_keys` and work on an organization's external key configs. They offer six operations: create, list, get, update, delete and validate.

```
POST   /v1/organizations/external_keys
GET    /v1/organizations/external_keys
GET    /v1/organizations/external_keys/{external_key_id}
POST   /v1/organizations/external_keys/{external_key_id}
DELETE /v1/organizations/external_keys/{external_key_id}
POST   /v1/organizations/external_keys/{external_key_id}/validate
```

Create and list, the first two lines, use the base path. Get, update, delete and validate, the remaining four in that order, each target one config through its ID, written as `{external_key_id}` in the path.